**Q: Got an `HttpResponseFor<Message>`. How do I turn it into a `Message`?**

Call `parse()` on it. In the Anthropic Java SDK, `HttpResponseFor` is what a call returns when it is prefixed with `withRawResponse()`, the option for reading HTTP headers, status codes and the raw body. That wrapper can still deserialize the response into an instance of the Java class, so one request gives you both the HTTP details and the typed object:

```java
HttpResponseFor<Message> message = client.messages().withRawResponse().create(params);

int statusCode = message.statusCode();
Message parsedMessage = message.parse();
```

In this snippet `client` is an `AnthropicClient` and `params` is a `MessageCreateParams`. You don't need to write your own JSON mapping to get the `Message`.